**Q: What gets left behind when I import a claude.ai project with a main chat and threads?**

In Claude Desktop on third-party (3P), version 20.24353.0 or later, such a project arrives as an ordinary project, but its files and its scheduled tasks do not come with it. Its memory comes only if you select **Bring Claude’s memory too** in the import wizard's **Review** step, and even then the import skips notes that it can't match to one project.

Your plan matters as well. An export from a Team or Enterprise plan contains neither the project's instructions nor its memory, so selecting the checkbox won't bring that project's memory. Save whatever you need from claude.ai yourself.